**Q: I only have about six documents to give the law-student plugin during setup. That means the skills won't run, right?**

No, they will still run. The cold-start interview in the law-student plugin (part of Anthropic's claude-for-legal GitHub repository) aims for ten to twenty of your documents, and says more is better. Past outlines, old exams, graded essays, syllabi and papers you wrote all count. If you share fewer than ten, your practice profile, the configuration the interview writes about you, is flagged `LIMITED DATA`. The skills keep working under that flag, but their outputs are thinner, because they are pattern-matching on less of your actual work. With six documents you would get the flag.